A developer maintaining a real-estate listings assistant notices that a Console Admin API key was committed to a public repository. She deletes the key right away and assumes the incident is over.

Whether it's over depends on a Claude Console setting on the Security page: **Allow API keys to perform sensitive actions**. Sensitive actions are Claude Admin API requests that can change access, weaken protections, or move data, and API keys can't perform them by default. With the setting on, whoever found the leaked Console Admin API key could have used it to invite themselves as an admin. Deleting the key wouldn't remove that person from the organization.

If the setting was on, she should check the organization's members for an unfamiliar admin. Removing an admin through the API works with an access token that an admin gets by signing in with the `ant` CLI.